The head of a budget office is handing over leadership of her team's Claude for Government organization but plans to keep working there as a regular member. Samir, the administrator making the change, assumes that she will stay where she is once her top role is gone.

That assumption may be wrong. After a person's Primary Owner role is removed, routing rules can move that person to another organization. Release 2026.11.19.1 of Claude for Government added a warning that says so, shown before the Primary Owner role is removed.

Because the warning appears ahead of the removal, Samir has the chance to stop and consider whether the tenant's routing rules would place her in a different organization. He can then decide whether to go ahead with removing the role.